Mei, a backend developer, has just corrected the path to her team's launcher script in her Claude Code settings. She is about to send off another background task and wonders whether saving the file was enough.

One step remains. The path lives in `CLAUDE_CODE_PROCESS_WRAPPER`, set in the `env` block of Claude Code settings, and after fixing it she should restart the background service, which is the process that hosts background sessions. She does that from a shell:

```bash
claude daemon stop --any
```

With the old service stopped, her next dispatch starts a wrapped one, meaning a service started through the launcher. To confirm, Mei can open `/status`, which shows the resolved launch command in its Self-exec entry and warns when the running background service doesn't match it.